**Q: How do I get Claude to run something on a recurring basis? Do I need to learn some scheduling syntax?**

No special syntax is needed. A scheduled task is a saved prompt that Claude runs automatically, and you can create one in two ways. You can go to Scheduled in the sidebar, give a prompt and pick a schedule. Or you can just ask Claude; plain wording like "every day at 6am" is enough, and most scheduled tasks get created that way. For example:

```
Set up a scheduled task for every weekday at 8am: pull our open pipeline from the connected CRM, summarize the deals that changed stage yesterday, and post the digest to our team channel.
```